**Sequence: from intake to search in a freedom-to-operate triage**

These are the early stages that the `fto-triage` skill sets out for Claude once the practice profile has been read. The skill ships in the ip-legal plugin of Anthropic's claude-for-legal repository and gives a first look at potentially blocking patents, never a clearance to launch.

**Stage 1: one batch of questions.** Intake covers five topics together: what the product, process or feature is in technical terms, without the marketing pitch; supporting detail such as diagrams or specs; the jurisdictions involved; patents already known; and how close launch is. Known patents might come from a competitor's portfolio, a standard-essential patent (SEP) pool, a letter from a non-practicing entity (NPE), or an engineer's remark.

**Stage 2: reading the timing answer.** A launch that is months out makes the triage early and leaves design-around available. For a product that is already shipping, the skill's phrase is "cover-our-downside mode."

**Stage 3: checking scope.** Only utility patents are analyzed. Patents prefixed `D` (design), `RE` (reissue) or `PP` (plant) are flagged and routed out instead of being claim-charted, that is, compared with the product element by element. Plant patents are out of scope and go to plant-patent counsel. For a reissue, the skill says to treat it as a utility patent while adding flags for the recapture rule and for intervening rights under §252.

**Stage 4: the preliminary search.** Where Solve Intelligence is connected, Claude searches across the technical description and records the query, the search date, the jurisdictions covered and any date window (current in-force patents, recent published applications). A patent-research MCP connector such as a PatSnap export or Google Patents Public Datasets is used when available.